Yusuf is designing the "add a server" screen for a note-taking app. His draft has a dropdown asking users whether their MCP server is the old kind or the new kind, a question that few of them could answer.

The Model Context Protocol (MCP) specification, revision 2026-07-28, lets the client find out. A client that wants to support older servers on the deprecated HTTP+SSE transport (2024-11-05) should accept a server URL from the user, which may point to either transport. It should first POST a request to that URL with an `Accept` header listing both content types:

```text
Accept: application/json, text/event-stream
```

When the POST succeeds, the client can assume the server supports Streamable HTTP. Yusuf removes the dropdown, keeps one URL field, and runs this POST as the first step of connecting.